`ncr-writeup`, the nonconformance report (NCR) skill of Anthropic's Claude for Manufacturing plugin, instructs Claude never to assert a requirement it cannot locate. Requirements come from a drawing, a spec, a standard clause or a customer PO (purchase order) flow-down. If none can be found there, Claude flags the NCR as blocking. The quick start states the rule in one line: "Cite the requirement. Cannot locate one? Flag blocking. Never invent one".